**Does the Anthropic managed Claude offering on Google Cloud have its own naming quirks? I run one older dated model and one newer one.**

It has none for either model. Claude Models on Google Cloud (Anthropic managed) follows the Claude API's model ID format on both sides of the 4.6 generation line. A model from before that generation keeps its hyphenated snapshot date, as in `claude-haiku-4-5-20251001`. A model from the 4.6 generation or later uses the dateless form, as in `claude-opus-4-7`. Make sure you know which Google Cloud offering you're on, though. The separate Google managed one writes the date of older models after an `@` sign, as in `claude-haiku-4-5@20251001`.